**`user_profile_not_billable` for a brand-new organization**

Among the causes of `403 user_profile_not_billable` in Claude Platform linked billing (beta) is a new customer organization that linked before setting up billing, which is allowed. Until billing exists, the Claude API answers with this `403`; the out-of-credit code, `402 linked_organization_spend_limit_reached`, applies to organizations that have billing set up and no credit. Ask the customer to buy credits on their Billing page (platform.claude.com/spending/billing), then resend the request. The purchase may not apply right away, so retry later if either code persists.